**What software makes up the desktop in a Claude computer use sandbox?**

*I've run headless Linux for years. Just give me the stack: display, window manager, apps.*

The display in the computer use computing environment is a virtual X11 display server running on Xvfb. It draws the desktop that Claude receives as screenshots and drives through mouse and keyboard actions.

On top of that sits a lightweight Linux desktop, with Mutter as the window manager and Tint2 as the panel. The pair gives Claude a consistent graphical interface to work in.

Linux applications come preinstalled so that Claude has something to complete tasks with. They include Firefox, LibreOffice, text editors and file managers.